`/metrics-review` is a skill that ships with the Product Management plugin for Claude Cowork. It reviews and analyzes product metrics, providing trend analysis and actionable insights. The skill comes already structured around three steps: find the anomaly, segment the data down to the driver of the change, and write the story. It serves as a starting point that a user can later customize with their own practices.